Out of habit, Mei opens her terminal at the top of her company's repository every morning and works there all day, wandering through billing, search and notifications code. By afternoon, the set of team-written procedures available to Claude seems far longer than it was at nine o'clock.

This follows from how Claude Code scopes skills, the on-demand instructions kept in `.claude/skills/` folders. A session started at the repository root has the root skills in scope, plus the skills of each subdirectory that Claude touches during the session. In a large codebase these can accumulate into the hundreds, and Claude chooses among them by name and description.

When a task belongs to one area, Mei can start Claude Code from that subdirectory, such as `packages/api/`. The list then covers that directory, its parents up to the root, and the user and enterprise levels.